**Claude Tag availability: CMEK and HIPAA configuration**

Claude Tag, which runs Claude in Slack, is not available to organizations that have a customer-managed encryption (CMEK) policy. It is likewise unavailable to organizations that have the HIPAA configuration applied to Claude Code (local mode) and Cowork (local mode). These two exclusions stand alongside a third: organizations with Zero Data Retention (ZDR) enabled can't use Claude Tag either.